**Keeping a user's optional plugins across organizations in Claude Desktop**

When an optional plugin marketplace has the same source in a user's old and new organization, the optional plugins that the user had turned on from it could return with no prompt. Claude Desktop added this automatic reinstall in v2.42304.0, released on 2026-10-15, for any optional `allowedPluginMarketplaces` entry meeting that condition. The managed setting that performed it was `claudeAiImport.automatic3pImport`.